`"global"` and `"us"` are the two values that the Claude Messages API accepts for `inference_geo`, the parameter that sets where model inference runs on Claude 4.6 and later models.

| Value | Effect |
| --- | --- |
| `"global"` | The default. Any available geography may serve the request, for optimal performance and availability. |
| `"us"` | Only US-based infrastructure runs the inference. |

On these models, `"us"` costs 1.1x the standard rate for input tokens, output tokens, cache writes and cache reads, while `"global"` carries standard pricing.